**Explaining to a model how to load Agent Skills**

A list of skill names and descriptions shows a model which Agent Skills are available, but it doesn't say when to use them or how to load one. An agent fills that gap with a few lines next to the list, phrased to match its activation mechanism, whether that is file reading or a dedicated tool. Task-specific detail doesn't belong there, since each skill supplies it once loaded. These few concise lines beside the skill catalog are the behavioral instructions.